# Briefing: matching a need to a tool type name in the Claude beta Messages API

Many types in Anthropic's beta Messages API have similar names. This guide starts from what a developer wants to do and points to the type involved.

**To configure the tools of an MCP server as a group,** use `BetaMCPToolset`. It controls whether the tools are enabled and their `defer_loading` setting for the server's whole set, and it accepts optional overrides for single tools.

**To declare a web tool,** look in `BetaToolUnion`, the union of tool definitions. Its members include `BetaWebSearchTool20260318` for search and `BetaWebFetchTool20260318` for fetch.

**To declare tool search,** choose between the two types in that same union, `BetaToolSearchToolRegex20251119` and `BetaToolSearchToolBM25_20251119`.

**To declare the advisor tool,** use `BetaAdvisorTool20260301`, also a member of `BetaToolUnion`.

**To learn who made a tool call,** read the optional `caller` field on a tool use block. `BetaToolUseCaller` states which party invoked the call, either the model directly or a server tool on the model's behalf. Code that handles the field should expect three types: `BetaDirectCaller`, `BetaServerToolCaller` and `BetaServerToolCaller20260120`.

**To recognize an object whose `type` is `"tool_uses"`,** note the plural. `BetaToolUsesKeep` has that `type` and a numeric `value` that cannot go below 0:

```json
{ "type": "tool_uses", "value": 3 }
```

The singular `"tool_use"` is the `type` of a block that records a tool call, which is where `caller` appears.